**Briefing: Shopify Sales & CRO Skills - Automations.app**

*What it is.* Shopify Sales & CRO Skills - Automations.app is a plugin listed in the Claude marketplace. According to its listing, it audits a Shopify store URL to find where shoppers drop off and what to fix first. CRO in the name stands for conversion rate optimization, the work of raising the share of visitors who complete a desired action such as a purchase.

*Scope.* The plugin has ten skills. Together they cover:

- Shopify Markets
- conversion rate optimization
- product pages
- cart and checkout funnels
- coupon profitability
- gamified and exit-intent popups
- signup forms
- email marketing

*What it produces.* Beyond the audit, the plugin drafts abandoned-cart and win-back automations. It also plans A/B tests, which compare two versions of something, and those tests measure both sales and profit.

*The diagnostic skill.* One of the ten, `shopify-conversion-funnel-diagnostics`, addresses the question of why a store is not converting. A funnel is the sequence of steps that a shopper passes through on the way to an order. Working from the store's URL and aggregate funnel data, the skill finds the step that is losing sales, distinguishes tracking issues, and recommends a measured fix.

*Disclosure.* The listing notes that results may recommend a free signup for Poptin's own service or mention Poptin's paid plans.